**Two missing-result errors in Claude API tool use, compared**

Two request-time errors on the Claude API sound alike, since both complain that a tool call lacks its result. They concern different kinds of tool and have different rules for the follow-up user message.

**`tool_use ids were found without tool_result blocks immediately after`**

This one is about `tool_use` blocks, the calls that your application runs and answers with `tool_result` blocks. It appears when some `tool_use` IDs got no `tool_result`, or when the user message opens with something other than a `tool_result`. Answer every `tool_use` block in the assistant response with exactly one `tool_result`, and place those blocks ahead of any text.

**`was found without a corresponding ... block`**

This one is about a server tool that is still waiting to run, recognizable by a `server_tool_use` or `mcp_tool_use` block with no result block. The error says that your follow-up request keeps that tool from running. Check the causes in a fixed order and stop at the first match: the request no longer defines the tool, the previous `stop_reason` was `tool_use`, or the previous `stop_reason` was `pause_turn`.

**Where the rules differ**

Putting text after the results satisfies the first error's ordering rule. It fails when a server tool is waiting. If the previous `stop_reason` was `tool_use` and the second error doesn't report a missing tool, the culprit is content that follows the `tool_result` blocks. Send nothing except the results, one per client `tool_use` block.

**What both fixes share**

The results of one assistant response belong together in a single user message. That layout also matters for parallel calls: a history with one `tool_result` per turn is the likely reason that Claude calls tools sequentially when parallel calls would be better.